**Go or no-go checkpoints for a Kubernetes upgrade of self-hosted Claude Managed Agents**

Apart from a patch release, an upgrade includes a migration, a database schema change that can't be undone. Each checkpoint below has a condition to settle before the upgrade moves on.

1. **Did the backup finish without errors?** A backup that showed any error isn't usable. Fix the cause and make it again. Testing the backup confirms that it loads.

2. **Was the encryption key ever rotated over a possible leak?** If so, replace the signing key now, after the backup and before the new release starts.

3. **Is the database quiet?** The new release runs the migration before it starts the server. Look at `pg_stat_activity`, and proceed only if it shows no long-running query and no long-running transaction, since either can block the migration.

4. **Does the deployment autoscale?** Servers stopped for the upgrade are not started by the usual `helm upgrade` of the server chart in that case. A separate two-step procedure for autoscaled servers starts them.

5. **Did the server chart upgrade succeed?** The sandbox chart waits for that success. Upgrading it starts the dispatcher, which manages sandboxes. Run the command for every environment, substituting its Helm release name, namespace and sandbox values file:

   ```bash
   helm upgrade cma kubernetes/chart --namespace cma -f cma-values.yaml --wait
   ```

   On GKE 1.36.3-gke.1767000 or later with sandboxes on the `v1alpha1` API, use the steps for that GKE version.

6. **Can an agent run a command?** Start a session and ask for one. Success means clients can resume sending messages and postponed changes, such as replacing exposed secrets, can be finished. If the release doesn't start or the command doesn't run, troubleshoot, and roll back if the cause can't be fixed.